A person who wants a Claude subscription that also comes with some credit toward the Claude API should look at Max, Ultra or Team. Each of those three plans includes an amount of credit for the API every month. Anthropic calls this benefit monthly API credits, and it appears among the key benefits of the Claude Max plan for individual consumers.